**Keeping the Claude for M365 sign-in in Office on the web**

The Claude for M365 add-in needs the right browser setup to keep a user's sign-in in Office on the web. Use a browser other than Safari, and open a normal window instead of a private one. The browser profile must also keep site data and must allow that data for embedded sites.